The `submit-solution` skill in the anthropics/cwc-workshops repository names its own triggers in the `description` field of its SKILL.md front matter. It is meant to be invoked when the user says "submit", "I'm done" or "open a PR", or when the user asks how to share their solution. The skill helps an attendee of the StockPilot workshop commit their starter-agent decomposition and open a pull request.

```yaml
name: submit-solution
description: Guide a workshop attendee through committing their starter-agent decomposition and opening a PR with their solution + workshop feedback. Invoke when the user says "submit", "I'm done", "open a PR", or asks how to share their solution.
```